**My Claude Code loop just keeps going. Does Anthropic cover this anywhere?**

Anthropic's webinar "Startup Builds: Getting Started with Loops" covers that problem: how to fix a loop that won't stop is one of its stated learning points. Mark Nowicki of Anthropic's Applied AI team leads the session, which is available on demand on claude.com. The webinar also offers material to take away. Its description promises attendees "runnable loop recipes you can rerun on your own codebase the next day." The same session teaches how to build a loop that finishes, by defining what done means, setting a budget and adding a checkpoint.